Infrastructure debt is the last of six technical debt categories listed in the tech-debt skill of Anthropic's Engineering plugin, published on GitHub in anthropics/knowledge-work-plugins. The skill's examples are manual deploys, no monitoring and no IaC, where IaC stands for infrastructure as code. For risk, the skill names two outcomes: incidents and slow recovery.